On his first day owning an AI coding rollout, an engineering manager at a fintech startup asks a plain question: which settings should be switched on before anyone starts using Claude Code on Google Cloud?

Three examples of sensible starting defaults appear in the claude.com article on managing costs and ROI for Claude Code on Google Cloud, dated October 27, 2026: an org-wide spend cap, a default model, and a model allowlist (a list of the models that are permitted). These line up with how the bill is formed, since Claude Code spend depends on how many tokens tasks consume and which models handle them, and each model has its own price per token. The article treats the three as initial settings. Once usage data comes in, the manager refines them for particular roles and teams.